Can the safeguards be turned on for just one model in a shared workspace? No. On Claude Models on Google Cloud (Anthropic managed), Enterprise Frontier Safeguards (beta) takes in each request to each model in any workspace where it's enabled. A team that wants it for one model's traffic moves that traffic into a different workspace and enables the feature there. That workspace must be one other than the Default Workspace, which is unable to use Enterprise Frontier Safeguards.